**Q: Show me the Python for creating an `AgentToolContext` by hand. Plain constructor, or something else?**

Open it as an async context manager and build the tools inside the block. Here `client` is your SDK client and `work` is the work item that you claimed from a self-hosted Claude Managed Agents environment:

```python
from anthropic.lib.tools.agent_toolset import (
    AgentToolContext,
    beta_agent_toolset_20260401,
)

async with AgentToolContext(
    workdir="/workspace", client=client, session_id=work.data.id
) as env:
    tools = beta_agent_toolset_20260401(env)
```

The context defines the working directory and path policy for tool calls. With `workdir="/workspace"`, the session's skills are downloaded to `/workspace/skills/<name>/`. The `tools` value holds the standard `bash`, `read`, `write`, `edit`, `glob` and `grep` implementations, ready for the session tool runner. Managed Agents is in beta under the `managed-agents-2026-04-01` header.